**Cross-message caching in the Claude API**

Cross-message caching describes how Claude's prompt caching spans multiple messages and message types. When a cache breakpoint (a block marked with `cache_control`) is placed in a later message, all previous messages, whether user, assistant or another type, are included in the cached content. With a user message, an assistant reply and a final user message that holds the breakpoint, the cached work covers all three. This suits conversations whose entire context should be cached up to a certain point.